**How the Code Review Plugin Is Built**

The Code Review Plugin, found in Anthropic's claude-plugins-official repository, automates pull request (PR) review through a command named `/code-review`. Boris Cherny is its author, and its README gives the version as 1.0.0.

Four reviewing agents run in parallel. Two of them audit compliance with CLAUDE.md, the guideline files kept in a repository, and the pairing exists to give guideline checks redundancy. A third agent is a bug detector that looks for obvious bugs in the changes only. The fourth is a history analyzer, which draws context from git blame and from the repository's history.

Scoring is handled by a separate group of agents. The plugin uses one confidence scorer per issue, so the number of scorers follows the number of issues found, and each issue is judged independently. A scorer assigns a value from 0 to 100 and takes into account the strength of the evidence and its verification. When an issue concerns CLAUDE.md, scoring verifies that the guideline explicitly mentions it. A threshold, 80 by default, then filters out the low-confidence issues.

The plugin's link to GitHub is `gh`, the GitHub command-line interface. It relies on `gh` for four jobs: viewing PR details and diffs, fetching repository data, reading git blame and history, and posting review comments.